**Q: What does "cite-then-fetch" mean in Claude tool use, and how is it configured?**

Cite-then-fetch is a pattern that combines the web search tool with the web fetch tool on the Claude API. Search surfaces candidate URLs, and fetch retrieves the full content of a page. Claude runs a search, reads the snippets that come back, chooses the two or three results that look relevant, and fetches just those. Being selective this way avoids fetching everything upfront.

To enable it, put both tools in the request's `tools` array:

```json
{
  "tools": [
    { "type": "web_search_20260209", "name": "web_search" },
    { "type": "web_fetch_20260209", "name": "web_fetch" }
  ]
}
```